**Claude Opus 4.5 and Claude Haiku 4.5: extended thinking only**

Claude Opus 4.5 and Claude Haiku 4.5 offer a single thinking mode in the Claude API: extended thinking, set with `thinking.type` as `"enabled"` and a fixed budget in `budget_tokens`. Adaptive thinking, the mode whose depth comes from an effort level, is absent on both. Thinking requests to these models should retain `budget_tokens` until the application moves to a model that has adaptive thinking. Claude Opus 4.5 is itself a deprecated model.